**The analysis allowance**

The analysis allowance is a rough amount added to an eval hill-climb budget for the turns spent on analysis in each round of improving a Claude-powered app. It is typically small compared with the eval runs themselves, but it still belongs in the estimate. The duration side of the same budget is held to a stricter standard: the wall-clock time of a pass is measured by timing a real run from start to finish and scaling the result, with no estimating.